**Design note: the three things learners build in AI Fluency for Scientists (beta)**

Learners in the Claude Academy course AI Fluency for Scientists (beta) build a workspace, an agent and a benchmark. Each one answers a particular limit in how scientists use AI.

**The workspace.** This is a place where Claude already knows your research. Its purpose is to end the repeated explaining of what you work on.

**The agent.** A chat has a built-in ceiling: you direct every step, so the AI saves time only while you are there. Working agentically means handing over a whole workflow instead. The course section "Learn to work agentically" teaches the handover together with the way to know whether the result can be trusted. Two things come out of it. One is a tested skill that does part of your work the way you would. The other is an agent that finds the new papers in your field and reports to you every week.

**The benchmark.** New models come out often, and their public scores say little about an individual scientist's work. The course therefore has you build a five-task benchmark of your own, a repeatable way to measure whether AI is getting better at the tasks you care about. When a new model appears, the benchmark lets you tell in minutes whether it is better at your work. The same part of the course, "Set benchmarks for the progress that matters to you," has you decide in advance what you will do when that happens.